# Troubleshooting: Claude Sonnet 5 seems unaware of something from spring 2026

**Symptom.** You ask Claude Sonnet 5 about an event from March 2026, and the reply misses it or gets the details wrong. You expected Claude Sonnet 5 to be as current as Claude Opus 5, since both names end in 5.

**Likely cause.** The two models have different knowledge cutoffs. A knowledge cutoff is the date where a model's training data stops. For Claude Sonnet 5 that date is January 2026, and for Claude Opus 5 it is May 2026. March 2026 lies after the first date and before the second. Any Claude model may lack accurate information when the question concerns events later than its own cutoff, which is the position Claude Sonnet 5 is in here.

**What to check.**

1. Confirm the full name of the model that answered. A matching version number is not evidence of a matching cutoff. Claude Fable 5 is a second case: like Claude Sonnet 5, it was trained on data up until January 2026, four months short of Claude Opus 5.
2. Write down when the event happened.
3. Compare that date with the model's cutoff.

**Reading the result.** If the event is later than the cutoff, treat the answer as possibly inaccurate. For the March 2026 event, that warning applies to Claude Sonnet 5 and Claude Fable 5, while the date sits within the training period of Claude Opus 5. For an event in July 2026, the warning applies to all three models.